**External-facing materials from a program toolkit**

External-facing materials are documents for recruiting participants and engaging stakeholders, and Claude can create them as a follow-up from a program toolkit it has already built in Excel. One example is a one-page program overview for potential participants that explains what the program offers, eligibility, benefits and how to apply. Another is an FAQ document that answers common questions from participants, employers and funders.